**Q: I want 30-minute breakout sessions in the Zoom Web SDK, so I set `timerDuration` to 30 when opening the rooms, yes?**

No, `timerDuration` is in seconds, so 30 minutes is 1800. It belongs to the `options` object of `ZoomMtg.BreakoutRoom.openBreakoutRooms`. The Breakout Rooms reference in the Zoom plugin for Claude shows five other options: `isAutoJoinRoom` (false lets participants choose), `isBackToMainSessionEnabled` (allows returning to the main session), `isTimerEnabled` (enables a countdown), `needCountDown` (shows the countdown) and `waitSeconds` (the wait before auto-join).

```javascript
ZoomMtg.BreakoutRoom.openBreakoutRooms({
  options: {
    isAutoJoinRoom: false,
    isBackToMainSessionEnabled: true,
    isTimerEnabled: true,
    timerDuration: 1800,
    needCountDown: true,
    waitSeconds: 60
  },
  success: (response) => console.log('Rooms opened:', response),
  error: (error) => console.error('Error:', error)
});
```